A designer complains that machine-built apps all look alike and asks how a written brief could steer away from that. The aesthetic guidelines in the Canopy build plan, located at `prompts/canopy/BUILD_PLAN.md` in Anthropic's archived riv2025-long-horizon-coding-agent-demo repository, show one approach by naming what to combine and what to avoid.

The combination is a forest canopy palette of deep greens, warm earth tones and amber accents; Space Grotesk headers with DM Sans body text; JIRA-inspired information density with better whitespace; and subtle organic touches such as rounded corners, soft shadows and natural color transitions. The plan states its aim as a distinctive look that is professional and functional but avoids "the typical AI-generated purple gradients, excessive rounded corners everywhere, and generic "modern" aesthetic." The designer can see that the brief allows rounded corners as a subtle detail while ruling out their overuse.